Recalling an earlier prompt with the up arrow, searching history with `Ctrl+R`, and completing shell commands after `!` all depend on one Claude Code file, so you lose them if you remove `~/.claude/history.jsonl`. A separate location backs the ability to resume, continue, or rewind past sessions. It also stores auto memory for all your projects, so both of those disappear when you delete the `~/.claude/projects/` directory.